Every weekday at nine, Pacific time, Dmitri starts his order-report agent by hand. He would like it to run on its own.

A Managed Agents deployment, which binds an agent to its environment, credentials and initial events, can carry a cron schedule. Dmitri sets one through the beta Update Deployment endpoint, `POST /v1/deployments/{deployment_id}`, with this body:

```json
{
  "schedule": {
    "expression": "0 9 * * 1-5",
    "timezone": "America/Los_Angeles",
    "type": "cron"
  }
}
```

The `expression` is the cron pattern, `timezone` is set to Los Angeles, and `type` is `cron`. The body is the same on Claude Platform on AWS and on Google Cloud (Anthropic managed). Sending `schedule` fully replaces any existing schedule. Omitting it preserves the current one, and sending null clears it, which returns the deployment to manual-only runs.